Ingrid, a computer science student, ran her first agent script and was puzzled. She expected one answer, yet her loop body fired again and again. She started adding a counter to break out after ten rounds.

That repetition is how `query` works in the Claude Agent SDK. The loop keeps running while Claude thinks, calls tools, observes the results and decides what to do next. Each iteration yields one message, which can be Claude's reasoning, a tool call, a tool result or the final outcome. The loop ends when Claude finishes the task or hits an error, so Ingrid can drop the counter.

In the Python SDK she can watch for the final outcome like this:

```python
import asyncio
from claude_agent_sdk import query, ClaudeAgentOptions, ResultMessage


async def main():
    async for message in query(
        prompt="Add docstrings to all functions in utils.py",
        options=ClaudeAgentOptions(
            allowed_tools=["Read", "Glob"], permission_mode="acceptEdits"
        ),
    ):
        if isinstance(message, ResultMessage):
            print(f"Done: {message.subtype}")


asyncio.run(main())
```